A brewery's recipe advisor shows answers that vary in tone from one request to the next, and the developer wonders how many models touched a given reply. Her workaround so far is timing requests and assuming that slow ones were retried.

The app uses server-side fallback, a beta feature on the Claude API (header `server-side-fallback-2026-07-01`) in which the API retries a refused request on another model and returns one response. That response already records what happened. The `usage.iterations` list names each model that ran, in the order that they ran, so reading it from first to last reconstructs the attempts. A `fallback_message` entry in the list means that a fallback model ran. Logging `usage.iterations` with each reply replaces the timing guesswork.